**WebSocket protocol for actions in the email-agent demo**

The WebSocket protocol in the Actions Specification (v2) of the email-agent demo, part of Anthropic's claude-agent-sdk-demos repository, defines four message types. Actions are specific operations that a user runs with one click in the chat interface. Three messages travel from server to client: `action_templates` lists the available templates, `action_instances` carries the actions that the agent generated, and `action_result` reports how an execution went. One message travels from client to server: `execute_action`.

```typescript
// Server → client
{ type: "action_templates", templates: ActionTemplate[] }
{ type: "action_instances", actions: ActionInstance[], sessionId: string }
{ type: "action_result", instanceId: string, result: ActionResult, sessionId: string }

// Client → server
{ type: "execute_action", instanceId: string, sessionId: string }
```